`APIStatusError` in the Anthropic Python SDK gained three attributes in version 2.5.0, released on 2026-11-04: `error_code`, `details` and `api_message`. That version also gave the client error classes for HTTP statuses and error classes for API error codes. On the API side, 2.5.0 added error details types along with new error type values.